**The `apify` agent**

`apify` is the agent included in the Apify plugin for Claude. It covers web scraping, automation and the development of Actors, which are Apify's serverless cloud programs. The plugin's listing says that the agent "Routes user requests to the appropriate skill or MCP tool based on intent," so the intent of a request determines where it is sent.